**Decision guide: isolating customers on Claude's cloud platforms**

Suppose an application serves many customers and gives each one a workspace, the unit that separates API usage and resources inside an Anthropic organization. How much access control that layout provides depends on the cloud platform. On both Claude Platform on AWS and Claude Models on Google Cloud (Anthropic managed), the cloud provider's identity and access management (IAM) decides who can call the API in a workspace. Members and workspace roles are not assigned on these platforms, not even through the Claude Console.

**If you run on Claude Platform on AWS,** IAM can enforce a boundary for each workspace. Every request identifies its workspace with the `anthropic-workspace-id` header, and IAM policies grant or deny access by naming the workspace's Amazon Resource Name (ARN). A policy can thus confine an IAM principal to one customer's workspace.

**If you run on Claude Models on Google Cloud (Anthropic managed),** the access boundary is the project. The workspace appears in the request's base URL, and IAM roles are granted on the Google Cloud project, so one role reaches every workspace in that project. Two layouts follow:

- *One project, many workspaces.* Resources stay apart, but the workspaces do not restrict who can read, use, or manage them. Customer separation rests on your application sending the correct workspace ID.
- *Separate projects.* Choose this when certain people or services must not reach certain resources. Every project has its own Anthropic organization, so you repeat the account setup in each one, beginning at step 2, enabling the services.